**One API call, several searches: is that normal for Claude's web search tool?**

*I assumed one request meant one lookup, and that I'd send a follow-up call for each extra query.*

It is normal, and you don't need a separate call per query. Once a Claude API request includes the web search tool, a supported model such as Claude Opus 5.6 works out from the prompt when a search is needed. The API executes the search and hands the results back to the model. That cycle can happen multiple times inside a single request. When its turn ends, the model delivers a final response with cited sources. If you want a ceiling on the repetition, the tool's `max_uses` setting caps the number of searches in a turn.